**I heard Comcast tried Anthropic's Mythos models on its own code and they mostly turned up what its scanners had already caught. Is that accurate?**

No, Anthropic's account says the opposite. Its October 6, 2026 article, "How Comcast and Booz Allen use Claude Mythos to find exploit chains and secure their codebases," reports that security teams at both Comcast and Booz Allen used Claude Mythos-class models to find, validate, and fix vulnerabilities that their existing scanners had missed. The two companies used the models through Project Glasswing. As the article's title indicates, the work included finding exploit chains, and by Anthropic's description it went past discovery to validating the findings and fixing them.